Extracting a summary and an intent from Claude's classification of a support ticket happens in one pass over the complete reply in Anthropic's ticket routing example. Since the parsing waits for the full text, the example leaves streaming off. With the Anthropic Python SDK, the request says so through the `stream=False` argument:

```python
client = anthropic.Anthropic()
message = client.messages.create(
    model="claude-haiku-5-5",
    max_tokens=2048,
    output_config={"effort": "low"},
    messages=[{"role": "user", "content": classification_prompt}],
    stream=False,
)
```

The variable `classification_prompt` is the prompt string that includes the ticket.